# Action items from the October 15, 2026 Claude Platform release

Each role on a team had something different to do after this release.

## Application developers using fast mode

Fast mode for Claude Opus 5.5 moved out of research preview. Any pending plan to request access could be dropped, and the model came with a default fast mode rate limit in the Start, Build, and Scale usage tiers. Header handling split by model:

| Model | Fast mode status | `fast-mode-2026-02-01` beta header |
|---|---|---|
| Claude Opus 5.5 | Out of research preview | Not required, and requests that send it keep working |
| Claude Opus 5 | Research preview | Keep sending it |
| Claude Opus 4.8 | Research preview | Keep sending it |

Removing the header from a shared client would have been wrong wherever Claude Opus 5 or Claude Opus 4.8 still received fast mode requests.

## Teams on Microsoft Foundry

Fast mode for Claude Opus 5.5 reached Claude in Microsoft Foundry, for deployments hosted on Azure.

## Owners of model selection code

`GET /v1/models` and `GET /v1/models/{model_id}` started reporting `capabilities.thinking.types.between_tools`. It says whether a model accepts `thinking: {type: "between_tools"}`, the setting that switches off up-front thinking.

## Claude Enterprise integrators

The Compliance API added a beta endpoint for Claude Enterprise organizations:

```
GET /v1/compliance/organizations/{org_uuid}/user_preferences
```

It returns the text that each member saved as **Instructions for Claude** in claude.ai and as **Global instructions** in Cowork. No new kind of credential was involved: callers use their existing Compliance Access Key and the `read:compliance_user_data` scope.